A museum's digital team plans two client applications for its exhibit-guide agents, a desktop tool and a browser tool, both signing in through Microsoft Entra ID. A curator who builds an agent in one should find it in the other.

With default settings, a self-hosted Claude Managed Agents server using single sign-on wouldn't treat her as one person. Entra ID issues a different `sub` (subject) claim for the same person in each client application, so the server would record her as several creators. Since the `developer` and `user` roles see only what the caller created, that split matters.

The fix is one setting in the issuer entry under `auth.issuers` in the settings file:

```yaml
subject_claim: oid
```

The server then identifies the person by the `oid` claim in place of `sub`. Entra ID also omits the `groups` claim for people in many groups, which needs separate handling.